Ten minutes before a leadership meeting, an IT manager is asked a single question about Claude costs: which person spent the most this month? He has no wish to build a report for one answer. Analytics chat in Claude Enterprise is made for this. It answers ad-hoc questions in plain language, so he can ask something like "who spent the most this month, and on which model?" It is the surface to use for a one-off question that doesn't need a report. If the question turned into a recurring review of trends, the analytics dashboard would be the better fit, and if finance wanted the data inside its own tooling for reconciliation or chargeback, that would be a job for the Analytics API.